Zero fees, missing stops and a thin sample are three conditions that one backtesting plugin in the Claude marketplace calls out in its reports. The plugin labels these warnings honesty flags and delivers them along with the grade it gives a backtest. By its listing's account, the flags exist to keep users from over-trusting a result. The plugin that reports this way is TextToQuant.